**One fix, one thread, then the rest**

Resending a batch of tasks that failed for a shared reason follows a set order in Claude Code Projects (public beta; Pro, Max, Ultra, Team, and Enterprise). Close the setup gap a single time instead of patching each task. Send one thread ahead of the others, a thread being the session Claude starts for a piece of work. The rest of the work follows afterward as new threads. The single correction belongs in either the project instructions or the project's environment.